# Decision guide: setting up and steering a study plan

This guide covers `/law-student:study-plan`, the exam-planning skill in the law-student plugin of Anthropic's claude-for-legal GitHub repository. The skill has four modes, selected by flag: `--build` (the default, which makes a fresh plan), `--update`, `--status` and `--cram`.

**Are you enrolled in a commercial prep course?** The skill's plan can supplement the course. Choose one of the two as your primary curriculum, because the skill warns against running two full curricula against each other.

**How many hours should you report?** Give the number you really have. The skill does not schedule your life and works only from the hours you say are available. Its warning is direct: overstate them and the plan will break in week 2.

**Do you want cram mode early?** Cram mode prioritizes high-yield topics over full coverage and normally applies when the exam is less than four weeks off. If you want it sooner, use `--cram`, a user override that forces cram mode even when more than 4 weeks remain.

**Have you missed sessions?** The plan file, `study-plan.yaml`, logs completed work in a list called `session_history`. When scheduled sessions fail to appear there, the skill treats you as falling behind. On the next `--update` run, or when any skill detects a stale plan, it directs Claude either to compress coverage or to note the gap and ask you.

**Are you ahead of schedule?** In that case the skill directs Claude to free up time for deeper drilling on your weak subjects.